The quality bar of a Claude API cost audit can be any one of three things found in the project: its eval, its test suite, or outcome checks for its LLM calls. The bar is what separates a saving from a regression. A project that has none of the three is not blocked permanently: building a minimal eval unblocks the tradeoff levers (budgets, effort, model choice and multi-model architectures), which exchange cost for intelligence and otherwise stay marked "needs an eval before applying".